The editor's autocomplete shows a developer at a dental-supplies shop a long row of similar class names when he only wanted one settings object for his agent's built-in tools. The row is intentional. In Anthropic's typed SDKs, each `configs` entry (a per-tool override) of the Claude Managed Agents toolset `agent_toolset_20260401` belongs to a union, meaning a type that can take one of several forms. The `type` field is the discriminator that tells the forms apart. There are eight members, one per built-in tool, with names such as `BetaManagedAgentsWebFetchToolConfigParams`, `BetaManagedAgentsWebSearchToolConfigParams` and `BetaManagedAgentsBashToolConfigParams`. He picks the member named after the tool he is configuring: the bash one for shell commands, the web search one for searching. In Go, Java, C# and PHP each entry is built from its per-tool type, whereas plain Python, TypeScript and Ruby dicts and hashes with `name`, `enabled` and `permission_policy` work unchanged.